**Claude Code or chat missing despite a role or seat in Claude Enterprise**

A member's custom role includes Claude Code, yet Claude Code stays unavailable because the member sits on a Chat-only seat. Another member can't chat on either seat type, because the chat capability was left out of their custom role. Both outcomes are expected on Claude Enterprise plans that offer Chat seats alongside Chat + Claude Code seats, known as dual-seat plans, where a seat-level restriction holds even against a custom role's grant.